# Worked Example: A Two-Day Authentication Change in Claude Code

Priya has to change how a large application refreshes tokens, and she expects the job to take more than one sitting.

**Day one, starting out.** She wants to approve the approach before Claude begins, so she launches Claude Code in plan mode:

```bash
claude --permission-mode plan
```

In plan mode, Claude reads files and proposes a plan before starting the work. Priya confirms that the mode is active when she sees `⏸ plan mode on` in the status bar.

**Day one, research.** Exploring a codebase this size would fill her conversation's context with file reads. She hands the exploration to a subagent, which reads files in a context window of its own and reports a summary:

```text
use a subagent to investigate how our auth system handles token refresh
```

Only the findings come back to her main conversation. For research she repeats often, she could define a custom subagent with its own tools and prompt.

**Day two.** Priya doesn't need to explain the task again, since Claude Code stores every conversation locally. From the same project directory she runs:

```bash
claude --continue
```

The command picks up that directory's most recent session. Had there been none, it would have printed `No conversation found to continue` and exited.

**Later that day.** After starting a separate session about an unrelated bug, she wants the authentication conversation back. It is no longer the latest one, so she types `/resume` inside the running session. From the shell, `claude --resume` would have let her choose it from a list.